**I'm a bit nervous about running `/claude-api latency-optimize` on my repo. Will it just start rewriting my Claude API calls?**

That depends on how you phrase the request. Typed bare, or followed by a question, the subcommand describes changes and leaves your code alone. If you say "make it faster", in whatever words, you have asked for changes, so it makes them: uncommitted, and one at a time or each as its own patch, so that each can be reverted alone. Committing needs a separate yes.

Changes that cost money are the exception. Even after "make it faster", a paid change is only proposed with its price. It gets written in once you have chosen a cost limit that covers it.